A public library's reference-desk bot on Claude Fable 5.2 just received a patch that stops it from rewording earlier patron questions. The team lead asks for one number showing whether the patch helped.

For preserved thinking, the feature of Claude Fable 5.2 that requires replayed `thinking` blocks to match the conversation recorded in their `signature`, that number is counted per conversation. For each one, the team records two things: did this conversation break, and at which turn. The unit is conversations that keep their reasoning, not requests that pass.

A request-level pass rate misleads here, because one early edit makes every later request in that conversation replay stale blocks. Comparing the count of broken conversations before and after the patch, along with the turns where breaks occur, tells the team whether the fix worked.